**Q: No Billing tab in my Claude for Government tenant admin navigation. A colleague at another agency has one. Is something broken?**

The tab is conditional, so its absence can be normal. In Claude for Government's tenant admin area, the **Billing** tab appears in the navigation only when credits apply to your tenant. If credits apply to your colleague's tenant and not to yours, they will see the tab and you will not.

When the tab is present, it opens the Billing page for tenant administrators. That page shows the available balance of each billing account (the pool of credit Anthropic sets up for a tenant), shows any credit that expired unspent since credit was last added, and lets you set spend caps for individual organizations.